**No rubric grading on a self-hosted Managed Agents server**

Rubric-based grading of an agent's work belongs to the hosted Managed Agents service, under the name outcomes. A self-hosted Claude Managed Agents server lacks it and returns `400` for a `user.define_outcome` event. State what you want done as an ordinary `user.message`. The Python SDK can send one while creating the session:

```python
import os

from anthropic import Anthropic

client = Anthropic()
session = client.beta.sessions.create(
    agent=os.environ["AGENT_ID"],
    environment_id=os.environ["ENVIRONMENT_ID"],
    initial_events=[
        {
            "type": "user.message",
            "content": [{"type": "text", "text": "Write a README for this project."}],
        },
    ],
)
```